**My Message Batch shows `ended`, so every request in it worked and I can read the replies without checking, correct?**

That status tells you less than that. `.processing_status == 'ended'` means the Message Batch has been processed and its results can be accessed. Each entry has its own result type, so test for `"succeeded"` before you read the message. With the Anthropic Python SDK, fetch the entries through `client.messages.batches.results()`:

```python
import anthropic

client = anthropic.Anthropic()
batch_id = "batch_abc123"
result_stream = client.messages.batches.results(batch_id)
for entry in result_stream:
    if entry.result.type == "succeeded":
        print(entry.result.message.content)
```